An email-triage service keeps its model name in a config file as `claude-haiku-4-5-20251001`. The developer has swapped in the new SDK client for a move from Claude Models on Google Cloud (Anthropic managed) to Claude Models on Google Cloud (Google managed), and now asks whether that string can stay.

It needs a one-character edit. For models earlier than Claude 4.6, the Google-managed offering separates the snapshot date, the date at the end of the ID, with `@` in place of the hyphen. Claude Haiku 4.5 changes like this:

```text
claude-haiku-4-5-20251001   (Anthropic managed)
claude-haiku-4-5@20251001   (Google managed)
```

Only the hyphen directly before the date is replaced; the hyphens in `claude-haiku-4-5` remain. The rule covers models earlier than Claude 4.6 only. Later models have Agent Platform IDs without a date, such as `claude-sonnet-4-6` and `claude-haiku-5-5`.